An agent that uses up a Claude Max plan's $100 USD of monthly API credits partway through the billing cycle does not stop if the linked Console organization also holds purchased credits. Its Claude API requests switch to the purchased balance and keep running. The same fallback applies to Ultra and Team plans. When that purchased balance needs replenishing, the setting that adds credits to it is auto-reload, provided the organization has turned it on.